A yoga studio owner is halfway through reviewing sales with Claude when PayPal starts refusing requests, and she needs to know whether she has to start over. The content-strategy skill in Anthropic's Small Business plugin gives Claude a set response for when PayPal's `list_transactions` returns a 429 error, the code PayPal may send when it rate-limits rapid repeated calls. Claude waits 30 seconds and retries. If the call is still blocked, it offers a fallback: "PayPal is temporarily rate-limited. Would you like to switch to QuickBooks/Square, or continue with partial data?" The skill's reason is that without retry logic it would fail mid-analysis, and it should degrade gracefully instead.